The README of the command-development skill, in Anthropic's plugin-dev toolkit for Claude Code, marks three enhancements as completed in its status list. The first is plugin command patterns, covering the `${CLAUDE_PLUGIN_ROOT}` environment variable, discovery and organization. The second is integration patterns, for coordinating agents, skills and hooks. The third is validation patterns, covering input, file and resource validation along with error handling.